**How long does a machine with an open stop or open repair order stay on the `down` line in morning-plant-pulse?**

It depends on the kind of record. The `down` line is written by `pulse_compute.py`, the compute engine of the morning-plant-pulse skill in Anthropic's Claude for Manufacturing plugin, and it names down machines that the lockout list does not already cover. An open stop in the newest export keeps a machine on that line until the machine reports good output 7 or more days later. An open repair order in the newest export keeps it there until the machine reports good output two or more days later. When a machine with an open repair order has no output rows at all, it stays on the line for 30 days.